**Claude Code in the cloud**

Claude Code is not limited to the terminal, because it can be used in the cloud too. Its basic description is using Claude in your terminal to write, review, and ship code, and cloud use is a second way of working with the same product. The Claude Help Center gives this option its own article, titled "Use Claude Code in the cloud."